**Store associates and AI: what are they meant to learn?**

Anthropic's Enterprise AI Transformation Guide for Retail groups store associates with customer service reps and content creators as frontline teams, and says these teams should master AI as a daily tool. It lists four skills for them. They should use AI-powered product information and inventory lookup, partner with chatbots to handle routine inquiries, and generate on-brand content. They should also understand when technology enhances human judgment versus when it replaces it.